**I tidy up messages before saving chat history. The tool search output is oddly nested, so can I flatten it to a list of tool names?**

Leave it exactly as received. Results from the Claude API's built-in tool search tool come back like this:

```json
{
  "type": "tool_search_tool_result",
  "tool_use_id": "srvtoolu_01ABC123",
  "content": {
    "type": "tool_search_tool_search_result",
    "tool_references": [{ "type": "tool_reference", "tool_name": "get_weather" }]
  }
}
```

The outer block points at the search call's ID, the inner `tool_search_tool_search_result` object holds the results, and `tool_references` lists the discovered tools. This block has to remain unchanged in the message history you send back. The API expands those references throughout the history, which lets Claude 4.5 and later models reuse a discovered tool in later turns without searching again.